Informal voice patterns, pinned guidelines, brand discussions and channel searches reach Tribe AI's Brand Voice plugin without any MCP connector being installed, and so do marketing materials, style guides, shared brand documents, Docs and Slides. The condition is that the user has connected the relevant service in Claude Desktop or Cowork, after which it appears as a tool. The first group comes from Slack and the second from Google Drive, the plugin's two native Claude integrations.